**Contents of the lite hill-climb report**

`build-report-lite.mjs` is the report builder that the claude-api skill's `/claude-api hillclimb` eval loop falls back to when the full viewer, `build-report.mjs`, is not on disk. Its output consists of a summary table and a set of per-case rows. Each row covers one eval case, shows the primary metric for every round, and links to the trace files, which hold the recorded conversations.